**Q: Can I pull only the agents my team made during a certain time window on Bedrock? And if one was created exactly at my cutoff, does it get dropped?**

You can, and it isn't dropped. The List Agents endpoint for Claude Managed Agents on Amazon Bedrock (`GET /anthropic/v1/agents`, beta) has two optional query parameters for creation time, both in date-time format. `created_at[gte]` returns agents created at or after the given time, and `created_at[lte]` returns agents created at or before it.

Both bounds are inclusive. An agent whose `created_at` is `2026-03-15T10:00:00Z` is returned when either parameter is set to exactly that timestamp. Supply both parameters to describe a window, or just one to leave the other end open.